# Trade-off analysis: should you pin a plugin before uploading to it?

A team that uploads builds of an organization-owned Claude Enterprise plugin through the Plugins API faces a one-way choice. Pinning (`served_version_pinned: true`) holds members on a chosen version, and it can never be reversed.

**Staying unpinned.** An API upload is normally served at once. When content scanning is on, the upload does not wait for its scan: the scan runs in the background, and you read the version for the result. Once the upload is the served version, members lose the plugin until its `content_scan` reads `completed` with `pass` or `warn`. The upload also cancels any wait, so a version that was stored pending its scan is then served only if someone chooses it.

**Pinning first.** Versions from the API or from a Git synchronization are stored and move `latest_version_id`, but are not served until someone chooses them. Members keep the current version while the new build is scanned and tested. The cost is that each such build needs an explicit choice from then on.

**Does scanning apply to you?** Content scanning is an organization setting in claude.ai. It is not offered to organizations that use customer-managed encryption keys or zero data retention. A version that was never scanned, for example one stored before scanning was turned on, shows `content_scan: null`. The scan does not withhold such a version, and it can be made the served version.

With scanning on, the pin is the way to avoid a gap in access during each scan. With scanning off, the remaining argument for a pin is the chance to upload a build, test it and then promote it.